# How to write test fixtures for a browser use executor

With Claude's browser use tool (`browser_toolset_20260801`), the executor is the code in your application that drives the browser and produces tool results. Fixtures let you check its output format without a live page.

**Step 1: Feed it a turn with two calls.** One Claude response can contain several `tool_use` blocks, sometimes after a text block. Use `navigate` with `{"url": "https://example.com/docs"}` and then `read_page` with `{"filter": "interactive"}`. Assert that the executor runs `navigate` first.

**Step 2: Compare the output with this expected message.**

```json
{
  "role": "user",
  "content": [
    {
      "type": "tool_result",
      "tool_use_id": "toolu_01NRLabsLyVHZPKxbKvkfSMn",
      "toolset_name": "browser",
      "content": [
        { "type": "text", "text": "Navigated to https://example.com/docs" },
        {
          "type": "browser_state",
          "tabs": [
            {
              "tab_id": "tab-1",
              "title": "Documentation",
              "url": "https://example.com/docs",
              "active": true
            }
          ]
        }
      ]
    },
    {
      "type": "tool_result",
      "tool_use_id": "toolu_01UvHU5cDyTZ2vXKf5wCkPqR",
      "toolset_name": "browser",
      "content": [
        { "type": "text", "text": "link \"Documentation\" [ref_1]\nbutton \"Search\" [ref_4]" }
      ]
    }
  ]
}
```

**Step 3: Assert the envelope.** The message role is `user`, the count of `tool_result` blocks equals the count of calls, and every result echoes `toolset_name`.

**Step 4: Assert the tab report.** The `navigate` result describes the tab it loaded in a `browser_state` block, and the entry in `tabs` has `tab_id`, `title`, `url`, and `active`.

**Step 5: Assert the references.** The `read_page` result is text in which each element has a reference such as `[ref_4]`. Claude's following turn can use a reference to click the element without locating it in a screenshot, so a line lacking one should fail the test.